Take the line `Job 12: 120 of 228 tests done so far. FAILED test_login`. It names the job, makes clear that the run isn't over, and reports a failure Claude hasn't been told about. The next report on Job 12 would carry the job ID again but drop `FAILED test_login`, since that output has already gone out. Text written this way is the `content` of a progress update, the extra `tool_result` with `status: "running"` that async tools on the Claude Messages API allow while a slow call continues.